A greenhouse-supply company wants growers to upload leaf photos, ask questions in Spanish or Dutch, and have the assistant check stock through a function. The developer starts a spreadsheet to see which model lacks which ability.

For Anthropic's four latest large language models, those columns come out identical. Claude Fable 5.2, Claude Opus 5.6, Claude Sonnet 5.6 and Claude Haiku 5.5 all take text and image input, return text output, work across languages and support tool use. Each has a 1M-token context window and a maximum output of 128K tokens on the synchronous Messages API.

So photos, languages and the stock lookup do not narrow the field; price, latency and the type of task do. Output is text, so the assistant describes a treatment in words rather than returning a picture.